Retrying is the application's job once events have begun to flow from a streamed request in the Claude API Rust SDK. After a stream starts, the SDK will not retry it. Consider a command-line summarizer that has shown three paragraphs when the API reports an error: the SDK does not repeat the request, and the failure reaches the program as `anthropic::StreamError::Event`. That variant has `kind()`, which the summarizer can consult while handling the error.